The firewall form at a piano-tuning agency has two columns, "incoming" and "outgoing". A developer matched the words, putting Anthropic's inbound addresses under incoming and its outbound addresses under outgoing. Now the scheduling app can't reach Claude, and Claude can't reach the agency's calendar server.

The columns are swapped. Anthropic labels its IP address lists from its own point of view.

* **Outbound addresses** (`160.79.104.0/21`, `153.61.208.0/20`) are where Anthropic connects from, for example when it sends a tool call to an MCP server. They belong in the agency's incoming column.
* **Inbound addresses** (`160.79.104.0/23`, `153.61.224.0/22`, and `2607:6bc0::/48` for IPv6) are where the agency connects to reach the Claude API, Claude Console and claude.ai. They belong in the outgoing column.

The inbound addresses don't apply to API requests on Claude Platform on AWS or Claude Models on Google Cloud (Anthropic managed).